**Why Claude Tag declines work in a channel that still has budget**

A Slack channel can be under its own cap and still see Claude decline new work, because the organization as a whole may have hit its cap. The opposite case also stops work: the organization has room, but the channel has used up its allowance. Each group DM is treated like a channel and gets the default limit for channels. This follows from Claude Tag counting channel spend against both the channel's limit and the organization-wide limit simultaneously.